`ZOOM_MEETING_PASSWORD` is the environment variable for the meeting passcode in the Unreal Meeting SDK reference of the partner-built Zoom plugin, found in the GitHub repository anthropics/knowledge-work-plugins. Its requirement is listed as "Conditional", unlike `ZOOM_SDK_KEY` and `ZOOM_SDK_SECRET`, which are marked "Yes". The passcode comes from the Zoom invite details or from the Meetings API.